For a classroom demo, a science teacher who writes some Python wants to ask a question about a PDF on the planet Earth and show students which pages back up the answer.

The Claude Academy course on Claude with Amazon Bedrock does this with the citations feature, which links Claude's statements to locations in the document. The code opens the file in binary mode (`"rb"`), then puts a document part and a text question in the same user message. `add_user_message` and `chat` are functions that the lesson's code calls, and `earth.pdf` sits in the same folder as the code.

```python
with open("./earth.pdf", "rb") as f:
    file_bytes = f.read()

messages = []

add_user_message(
    messages,
    [
        {
            "document": {
                "format": "pdf",
                "name": "earth",
                "source": {"bytes": file_bytes},
                "citations": {"enabled": True}
            }
        },
        {"text": "How were Earth's atmosphere and oceans formed?"},
    ]
)

response = chat(messages)
```

The line `"citations": {"enabled": True}` is what makes the response carry source locations.